How many beta headers does a client need for dynamic workflows, the beta feature of Claude Managed Agents in which an agent starts runs of a multi-agent program it has written? One. The list of required beta headers for the feature has a single entry, which carries the Managed Agents name and a date. Its exact value is `managed-agents-2026-04-01`.